Getting raw video frames out of a meeting with the Zoom Meeting SDK for Linux takes three calls, made after joining:

```cpp
createRenderer(&videoHelper, videoSource);
videoHelper->setRawDataResolution(ZoomSDKResolution_720P);
videoHelper->subscribe(userID, RAW_DATA_TYPE_VIDEO);
```

Here 720P is the resolution chosen in the Zoom plugin's example, and `videoHelper` is an `IZoomSDKRenderer*`. The headers are `rawdata/rawdata_renderer_interface.h` and `rawdata/zoom_rawdata_api.h`. The `videoSource` object defines `onRawDataFrameReceived(YUVRawDataI420*)`, `onRawDataStatusChanged` and `onRendererBeDestroyed`, because its class implements `IZoomSDKRendererDelegate`.